# Briefing: Event Handlers from Setup to Teardown in Zoom Web Component View

Event handling appears at several points in the preflight runbook for Meeting SDK Web Component View, part of the Zoom plugin in Anthropic's knowledge-work-plugins repository. Taken together, those points cover the whole life of a listener.

**At setup.** Handlers are registered in the first lifecycle stage, alongside SDK initialization. The runbook's order then continues with authenticating the SDK session or token, joining or starting the meeting or webinar with role-appropriate credentials, and finally handling in-meeting events and network/media state updates.

**During the meeting.** Three practices apply. Changes in meeting or session state should be correlated with the participant's identity and role. Reconnect and waiting-room transitions should be handled explicitly. Callback, promise and event handlers should be kept idempotent, meaning that running one again has no additional effect, so that duplicate actions are avoided.

**At teardown.** The app should leave the meeting and release SDK resources cleanly. Listeners and subscriptions should be removed when the component or app is torn down. The runbook pairs cleanup with upgrade posture and adds that quarterly version enforcement windows should be re-checked before release updates.

**When it goes wrong.** The runbook's fast decision tree has one branch devoted to listeners. If event behavior looks random, it points to listeners that were attached multiple times or detached too early. One of those mistakes concerns how listeners are added and the other concerns when they are removed, so a developer seeing erratic events has reason to review both the registration code and the teardown code.